Calls to a tool marked `always_ask` in the TypeScript Agent SDK can be approved by the auto mode classifier instead of the application's `canUseTool` callback if one annotation is missing. The MCP specification's default of `true` for that annotation does not help, because Claude Code reads the unset value as `false` while handling `always_ask` calls. The fix is to declare in `tool()` that the tool may perform destructive updates, by writing `destructiveHint: true` explicitly.

```typescript
tool(name, description, inputSchema, handler, {
  annotations: { destructiveHint: true },
});
```